**Egress policy checklist: ranges, hosts and DNS**

The egress policy on a container running a browser for the beta browser toolset (Anthropic Python or TypeScript SDK) controls which outbound connections the network permits. It has three parts:

- Link-local and private address ranges are blocked for IPv4 and IPv6, which covers the cloud metadata address `169.254.169.254`.
- Outbound connections are allowed only to hosts the task needs.
- DNS is allowed only to the container's resolver.

Where rules are written against IP addresses, resolve the permitted hostnames at container startup.